**After turning on async tools in Claude Managed Agents, one tool call sat unanswered and my handler never fired. It triggers on `session.status_idle`. What did I miss?**

The idle event is not a dependable trigger once async tools are involved. With async tools, a call can be waiting on your client while the session emits no `session.status_idle` at all, so a handler tied only to that status can leave the call unanswered.

Watch the tool-call events themselves as they arrive. For a custom tool, that is `agent.custom_tool_use`: its `evaluated_permission` tells you whether to run the call and send `user.custom_tool_result`. Keep your idle handling too, because `session.status_idle` and its `stop_reason` still report an agent that is awaiting a message, blocked on you, or paused at its budget cap.